Well-typed constants such as `Model.CLAUDE_OPUS_5` are the preferred way to set enum-like values in the Anthropic Java SDK. A constant gives you auto-complete and deprecation warnings. The alternatives, the `of(...)` factory method and the builders' `String` overloads, accept any string and are meant primarily for an undocumented or not yet supported value while you wait for an SDK release that includes it.

```java
.model(Model.CLAUDE_OPUS_5)   // preferred
.model("some-new-model")      // placeholder for a value the SDK lacks so far
```